Priya leads a platform team with a rack of build servers that already hold the company's toolchains. Her developers like starting coding sessions from their phones and browsers, and she wants that work to run on those servers.

Self-hosted environments in Claude Code fit this. Claude Code 2.1.224, released August 7, 2026, added them for Team and Enterprise plans. The command that sets one up is:

```
claude self-hosted-runner
```

It turns a machine or container that you own into a place where Claude Code web, mobile, and desktop sessions can run. Priya should confirm that her organization is on Team or Enterprise, check the installed version with `claude --version`, and then use the runner command on each server or container she wants to offer.